Usage credits on a Claude Team plan relate to usage that goes beyond seat limits. When usage credits are enabled, the organization's bill may include charges for that extra usage in addition to what it pays for seats. They are distinct from the monthly Claude API credits included with Team plans, whose usage is never charged to the Claude plan.